A failed save while turning on the beta Enterprise Frontier Safeguards (EFS) on Claude Models on Google Cloud (Anthropic managed) can come from choosing your bucket only once. It has to be chosen twice: first under **Sealed Safety Data storage**, then again under a second setting. That second setting can't be emptied for as long as the workspace stays on EFS, and its absence from the Claude Console is a reason to reach the Anthropic account team before any save. Its label is **Safety Case and Transcript storage**.